**Q: New to Go and to Anthropic's SDK. How do I look up my organization's spend limits, either one I already have the ID for or all of them?**

The Anthropic Go SDK has a separate beta method for each case, both on `client.Beta.Organization.SpendLimits`. With an ID in hand, call `Get` and pass the ID as a plain string. It sends GET /v1/organizations/spend_limits/{spend_limit_id} and returns one `*anthropic.BetaSpendLimit`. To browse the collection, call `List` with an `anthropic.BetaOrganizationSpendLimitListParams` value. That sends GET /v1/organizations/spend_limits and returns a `*pagination.PageCursor[anthropic.BetaSpendLimit]`, which is a page of limits.

```go
limit, err := client.Beta.Organization.SpendLimits.Get(ctx, spendLimitID)

var params anthropic.BetaOrganizationSpendLimitListParams
page, err := client.Beta.Organization.SpendLimits.List(ctx, params)
```

Both calls also return an `error`, which you should check before using the first value.